**`HOST` for LAN access to the MCP Inspector**

`HOST` sets the address that the MCP Inspector binds, replacing the default of `127.0.0.1`. Giving it a specific LAN address makes the Inspector reachable from another machine on that network:

```
HOST=192.168.1.50
```

The default origin allow-list follows the bind host, so a browser at `http://192.168.1.50:6274` is accepted with no further configuration. Keep authentication on when doing this, since the Inspector's backend spawns processes.